FORMS.md, the form-filling guide of the pdf skill in Anthropic's anthropics/skills repository, has a step titled "Validate Before Filling" for PDFs without fillable fields. It instructs Claude always to validate the bounding boxes, the rectangles in fields.json that mark labels and entry areas, before any filling takes place:

```
python scripts/check_bounding_boxes.py fields.json
```

Any errors that the script reports are to be fixed in fields.json before Claude proceeds to fill the form.